A release manager's Claude Code mod asks the person a question before a deploy step. Nobody is at the keyboard in CI, so the automated test has to pick the answer.

The mod asks with `$.ui.ask`. Under `claude plugin test`, that question is answered by a `tool.call` stub, because it arrives as a call to the `AskUserQuestion` tool. A stub is a function registered with `on` that answers in Claude Code's place, and this one maps the question's text to the chosen answer:

```typescript
on('tool.call', ($, e) => ({ result: { answers: { [e.questions[0].question]: 'Run it' } } }))
```

If the mod passes on other tool calls, they reach the same stub, so it should check `e.tool` first:

```typescript
on('tool.call', ($, e) =>
  e.tool === 'AskUserQuestion'
    ? { result: { answers: { [e.questions[0].question]: 'Run it' } } }
    : { result: 'ok' })
```